**Q: Claude user profiles: one per company, or one per person?**

It depends on who your customer is, because the rule is one profile per end customer. A user profile is the opaque ID your platform sends with each Claude request made for a customer. When you sell to a business, that company is the end customer and gets a single profile. When you sell to an individual, that person gets their own profile. A platform serving both would have company profiles for business accounts and personal profiles for individual customers. If you want to distinguish people inside a company customer, you can also send an opaque identifier in `metadata.user_id`.